**`wss://ws.zoom.us/ws`**

`wss://ws.zoom.us/ws` is the base of the WebSocket connection URL in the quick start of `setup-zoom-websockets`, a skill in the Zoom plugin for Claude. It takes two query parameters, `subscriptionId` and `access_token`. A code comment in the skill says the URL comes from your subscription settings.

```javascript
// WebSocket URL from your subscription settings
const wsUrl = `wss://ws.zoom.us/ws?subscriptionId=${SUBSCRIPTION_ID}&access_token=${accessToken}`;

const ws = new WebSocket(wsUrl);
```